An HTTP error status with no JSON-RPC error in the body can be a conforming answer to a header validation failure in the Model Context Protocol (MCP) Streamable HTTP transport, revision 2026-07-28. What matters is which component sent it. One class of component MUST reply with a suitable HTTP error status, for example `400 Bad Request`, but has no obligation to add a JSON-RPC error response. Those components are intermediaries, which stand between the client and the MCP server.